Version 2.19.0 of the `anthropic` Python package is the first one with permission policies on custom tools in Claude Managed Agents. It is also the minimum SDK version for the reference custom tool loop, the async client pattern that answers custom tool calls, handles their approvals and survives restarts. That loop runs on `anthropic` 2.19.0 or later together with Python 3.11 or later, and it builds on the async client:

```python
from anthropic import APIError, AsyncAnthropic

sessions = AsyncAnthropic(max_retries=10).beta.sessions
```